# Study notes: how Claude PHP SDK v1 stores enum arguments

Version 1 of the Claude PHP SDK is the first to use API version `2026-10-21`. It changes what an SDK object remembers when you pass it an enum case such as `AllowedCaller::DIRECT`. A case is the enum member itself, and its value is what `->value` returns.

**What you may pass.** Nothing changes here. Both `with()` and setters like `withAllowedCallers()` accept a case or its value.

**What the object keeps.** Releases before v1 kept the case exactly as given. Version 1 keeps the case's value, which brings the stored data in line with the types that the properties already declared.

**What stays the same.** The SDK sends identical JSON, and objects that it creates from a response are unaffected.

**Where code goes wrong.** Only read-back comparisons need attention. Test yourself on this snippet under v1:

```php
$tool = CodeExecutionTool20250825::with(allowedCallers: [AllowedCaller::DIRECT]);

$a = in_array(AllowedCaller::DIRECT, $tool->allowedCallers, true);
$b = in_array(AllowedCaller::DIRECT->value, $tool->allowedCallers, true);
```

The variable `$a` is false, because the array holds the value and the search is for the case. No exception points to the mismatch. The line that assigns `$b` is the form to use after upgrading.

**One more difference in v1, outside the code.** Like the other Claude SDKs and the `ant` CLI at their first `2026-10-21` versions, PHP v1 is licensed under the Apache License, Version 2.0, while the earlier releases keep the MIT License. If you track the licenses of dependencies, change the entry. Your application code needs no edit for it.